Full access, the permission that lets an installed artifact app run programs and read, change, or delete files, is restricted by authorship in Claude Desktop's beta Install as app feature. Claude generally doesn't allow an app to request it if someone outside the user's organization wrote part of the app, or if Claude can't confirm who made it. On Free, Pro, Max, and Ultra plans, "outside your organization" means any user other than the person installing the app.